Clinical and patient channels in Slack can be closed to Claude by name, so that an invitation doesn't lead it to read or respond there. Some Enterprise Grid setups are an exception to this. In the Claude Tag admin settings, open **Claude's access > Channels > Slack**, go to the **Advanced** tab, and under **Channels** enter a pattern such as `*-patient-*` in **Blocked channel patterns**.